**`claude --teleport` and branch switching**

`claude --teleport` changed how it handles git branches in Claude Code 2.1.330 (November 20, 2026). In some setups, though not all, the command was changed to print the git commands for switching branch and leave them for the person to run. When it is combined with `-p`, it exits with status 1 until the branch has been switched.

```bash
claude --teleport -p
```